`"omitted"`, as the `display` value for thinking on the Claude API, affects timing in a stream and leaves cost alone. The API sends no thinking text ahead of the streamed answer, which lets the answer start sooner. Billing still covers the full thinking, the work Claude did before answering, just as it does under any other `display` value.